**`API error: 429 ... · model not changed` in Claude Code**

```text
API error: 429 <the server's explanation> · model not changed
```

Claude Code prints this after you pick a model with `/model <name>`, or after an app connected to the session requests the switch. The API refused the minimal request that verifies the model, for a reason that has no dedicated error wording, such as a rate limit or a server error. The middle of the message holds the HTTP status and the server's own explanation. The session keeps its current model.